**Researching many files without filling your Claude Code context**

Every file Claude reads in a Claude Code session adds to the context window, so reading-heavy research can consume a lot of it. You can avoid that by having the reading happen elsewhere and getting back just the findings. In one illustrative session, the research used 9,890 tokens in a separate window, while the summary returned to the main conversation took 420 tokens. The helper that provides that separate window is a subagent.